The figures block in Anthropic's Claude for Manufacturing plugin, a code-produced table with one row for each reported number, is a required part of a skill's output. The shared file `computed-figures.md` gives the reason: "A rule that says "check your numbers" is a rule nobody can see being skipped. So the check is an output, not an intention." With the block present, a reader can verify that the prose matches it, that ratios share a computation with their parts and that subtotals reconcile, all without re-running anything.